Thirteen lessons go to Tool use, the largest module, followed by 12 on Model Context Protocol and 10 on Retrieval Augmented Generation. Working with the API has 9 lessons, Agents has 7, Prompt engineering has 6, and the Course introduction is a single lesson. Those seven modules are the ones listed for the Claude Academy course "Claude with Amazon Bedrock".